**The `platform-efs-attestation-2026-11-05` beta**

`platform-efs-attestation-2026-11-05` is the beta to use when you check whether a customer's user profile is marked as eligible for Enterprise Frontier Safeguards (EFS). Retrieve the profile with it and read `policy_attestations`, which is `policyAttestations` in Java and PHP and `PolicyAttestations` in C# and Go. Without the beta, the field might be empty, so the response can't confirm a mark. A mark made in the Claude Console might have the type `unspecified`, and it still counts.